Sixty percent of a model's context window is the figure to work out if something between self-hosted Claude Managed Agents and the model refuses compaction requests. That component might be a proxy, a model gateway, or the inference provider itself. After an upgrade from 0.17.0 or earlier, the refusal makes long sessions fail unless the deployment is configured for it. Calculate the token count for each model ID and list both under `compaction.summary_triggers`.